One conversation with a school district's bus-routing agent went wrong in the autumn, and an administrator put that single conversation on hold. It has stayed on hold under release 0.14.0, and the district is about to upgrade.

That hold might not last. In self-hosted Claude Managed Agents, sessions that were paused individually in 0.14.0 can run again after the upgrade. To keep such a session stopped, pause its agent, and do it before upgrading.

The cost is wider than the original pause, because pausing an agent stops all of that agent's sessions. The administrator has to weigh one bad session running again against halting every bus-routing session. On Kubernetes, a deployment with a paused agent also keeps `dispatcher.retentionDays` at `0` until that agent's sessions have run again.